**Q: We already have our own agent loop and don't want the tool runner. Can the browser toolset still be used from the TypeScript SDK?**

Yes. With the Anthropic TypeScript SDK's beta browser toolset (`browser_toolset_20260801`), pass `browser.toJSON()` in the `tools` of `client.beta.messages.create()`, where `browser` is your driver instance. Then answer each browser `tool_use` in the reply with `browser.toolResult(toolUse)`. A refusal or failure comes back as an `is_error` result, and after one your loop must not run the turn's later browser actions. Here `message` is the reply:

```ts
const content = 'Not executed: an earlier action in this turn failed.';
const results: Anthropic.Beta.BetaToolResultBlockParam[] = [];
for (const use of message.content) {
  if (use.type !== 'tool_use' || use.toolset_name !== browser.toolsetName) continue;
  const { id: tool_use_id, toolset_name } = use;
  if (!results[results.length - 1]?.is_error) results.push(await browser.toolResult(use));
  else results.push({ type: 'tool_result', tool_use_id, toolset_name, is_error: true, content });
}
```